Every conversation in a home-brewing companion starts out labelled "New batch". Once the brewer settles on a style, the label should say so. The developer currently keeps the better names in a separate lookup table.

The table is unnecessary, since a session in Claude Managed Agents (beta) has a `title` and `metadata` that can both be changed after creation. The operation is UpdateSession, and it uses `POST` on the session's own path:

```http
POST /v1/sessions/{session_id}
anthropic-version: 2026-10-21
anthropic-beta: managed-agents-2026-04-01
x-api-key: <key>

{"title": "Oatmeal stout, batch 12"}
```

The same call accepts `metadata`. From the SDKs, it is `client.beta.sessions.update` in Python and TypeScript or `client.Beta.Sessions.Update` in Go. The request must leave out `vault_ids`, a create-only field that is rejected on update.